**Q: What are the homepage requirements when publishing a Sign in with Claude OAuth app?**

There are three to check before you publish this beta integration:

- **It's set.** Enter it on the app's **Appearance** tab in the Claude Console or in the **Prove your domain** step of the checklist on the app's page.
- **The domain is yours.** An address on a hosting service's shared domain doesn't qualify, so a site that lives on one needs its own domain first.
- **You can edit its DNS.** Publishing can ask for a DNS record showing that you control the domain. The exception is a domain that your organization has already proven, where you don't need that access.

The app's domain is the homepage's hostname without a leading `www.`, so `https://www.example.com` gives `example.com`.